**Our design step came back saying the Fusion document had stray geometry in it. The feature list looks right to me, so I can still use the estimate with a warning attached, can't I?**

No. Under the geometry estimate contract of the claude-for-manufacturing plugin, an estimate whose `document_integrity.result` is `foreign_geometry` is not emitted as a usable estimate. That value means the design step failed, and the estimate exists only to say so. The check is there because the Fusion connector can replay an earlier script into later calls until Fusion restarts, adding geometry nobody asked for. Look at `document_integrity.detail`, which is required for any result other than `clean` and states what was found.